A manufacturer's IT manager looks after a dozen aging internal web tools, some on-premises and some in the cloud. He wants tighter control over who opens them this year, and rebuilding them is out of the question.

Anthropic's guidance "Preparing your security program for AI-accelerated offense" acknowledges that full zero trust, where every request between services is authenticated and authorized as if it came from the internet, is a multi-year program. The nearer step it offers is an identity-aware access proxy. The proxy puts device-verified access, gated by multi-factor authentication (MFA), in front of internal services without fundamentally changing their architecture.

According to Anthropic, each major cloud provider offers a native option. For on-premises or multi-cloud environments, several open-source and commercial alternatives exist, which covers the tools that the manager runs in the company's own server room.